An open-ended research task can cost more than planned, so the Claude Managed Agents beta offers a firm ceiling per session. Once spending hits the ceiling, the session pauses and reports `budget_reached`. Work can continue after you change the limit or remove it. You set the ceiling at session creation with `budget`. Write the amount in cents, so that a $5 cap becomes "500".